ASAPP, the contact center AI company that uses Claude for its GenerativeAgent product, envisions a future in which customer service roles evolve to focus on higher-leverage, uniquely human skills while AI handles routine conversations. Anthropic's case study pairs this vision with a caveat: ASAPP recognizes that organizational adoption takes time, and that a business process transformation involving millions of people requires careful, thoughtful implementation.